**No refresh token in the vault for a yoga studio**

A class-description writer needs a new access token for a yoga studio, and the developer finds no refresh token on file. The studio's original approval didn't include `offline_access`.

That explains the gap. In Linked billing, a feature of the beta Claude Platform OAuth service, a connection holds a refresh token only when the customer approved the `offline_access` scope. For an active connection without one, the fix is to send the studio to approve again with the same `scope` as before. That yields a new access token, and unlinking isn't part of it.

One exception changes the order. A repeat approval leaves an earlier access token unrevoked. If that token leaked, for example into a shared log, unlink the studio first so that the connection's tokens stop working, then request the approval.